**Q: New to this. We have a Git repo with a few plugin folders in it. Can I just point claude.ai's organization settings at it and have the plugins show up for everyone?**

The repository has to be a plugin marketplace first. For organization sync on claude.ai, which distributes your organization's plugins from a GitHub or GitLab repository, that means the repo contains a `.claude-plugin/marketplace.json` file listing your plugins and the location of each one.

An entry for a plugin folder committed in the same repository looks like this:

```json
{
  "name": "deploy-tools",
  "source": "./plugins/deploy-tools"
}
```

Organization sync reads the repository's default branch. On a Team or Enterprise plan it also applies rules to the repository and to every listed plugin source; for example, a marketplace on github.com or gitlab.com must be private or internal.